Node's `fs` module and `client.messages.create` together form the full TypeScript pattern for asking Claude about a local PNG through the Claude API. `fs.readFileSync` loads the file, `.toString("base64")` encodes it, and the resulting string goes into an image block that precedes the question. The `client` is an `Anthropic` instance from `@anthropic-ai/sdk`.

```typescript
import fs from "fs";

const imageData = fs.readFileSync("image.png").toString("base64");

const response = await client.messages.create({
  model: "claude-opus-5-6",
  max_tokens: 16000,
  messages: [
    {
      role: "user",
      content: [
        {
          type: "image",
          source: { type: "base64", media_type: "image/png", data: imageData },
        },
        { type: "text", text: "What's in this image?" },
      ],
    },
  ],
});
```